A multi-segment company needs more than one set of headline numbers in a competitive deck, so its profile adds a breakdown giving each segment's revenue, year-over-year revenue change, share of revenue, EBITDA, year-over-year EBITDA change and margin. Corporate costs are noted where they apply. Every target company, segmented or not, first gets a summary table of revenue, growth, gross margin, profitability, customers, retention and market share. These tables make up Step 3 of the competitive-analysis skill in Anthropic's anthropics/financial-services repository.